**Writing review guidelines once**

Consider a team that explains its code review practices to an agent at the start of every conversation in Claude Managed Agents (beta). Each explanation is a prompt, an instruction tied to that conversation and suited to one-off work, so the team has to give it again next time. What the team wants is guidance stored once as a filesystem resource, reused across conversations and loaded only on demand. The feature that works this way is a skill.